Jonas keeps embedded-firmware notes in a folder outside any git repository, with a hand-written `.claude/settings.local.json` inside. Its approvals did nothing at first. After he trusted the parent directory, they began working, though he never trusted that exact folder.

Claude Code runs git to tell whether `.claude/settings.local.json` is your own file or repository-supplied, and it does so only once the folder is trusted. Trusted means you accepted the workspace trust dialog for the folder or for a parent directory whose trust extends to it, or you're in a `-p` or SDK session, which counts as accepted.

Until then, outside your configuration home (your home directory, or a directory whose `.claude` subdirectory is set as `CLAUDE_CONFIG_DIR`), the rules are held like project settings. After the check, Claude Code applies the rules of an untracked file, or of a file outside any git repository, as it did for Jonas.